The owner of a chess-training site wants the Claude agent that analyses game files to work somewhere hosted in the cloud, with its network access restricted. Her Rust developer sees several similar-looking types and isn't sure which one holds which.

In Claude Managed Agents (beta), this is a cloud environment with limited networking. Three types from `anthropic::types::beta::environments` nest from the inside out. The network setting goes into the cloud config, and the cloud config goes into the create params:

```rust
use anthropic::types::beta::environments::{
    BetaCloudConfigParams, BetaLimitedNetworkParams, EnvironmentCreateParams,
};

let network = BetaLimitedNetworkParams::new();
let params = EnvironmentCreateParams::new("my-dev-env")
    .config(BetaCloudConfigParams::new().networking(network));
let environment_id = client.beta().environments().create(params).await?.id;
```

Any hosts the agent needs are listed with `.allowed_hosts([...])` on `network`. This code belongs in setup, with the ID stored; version-controlled files synced with `ant apply` are the recommended alternative.